**Which cache miss reason matches a changed tool list, system prompt, model or speed?**

Reordering, adding or removing tools between two calls to Claude's beta Messages API makes `tools` differ from the previous request, and the matching `cache_miss_reason` in the response's `diagnostics` is `BetaCacheMissToolsChanged`. A different `system` value corresponds to `BetaCacheMissSystemChanged`. Switching `model` corresponds to `BetaCacheMissModelChanged`, and that same object also covers a change in `speed`. Each one explains why the prompt cache couldn't fully reuse the earlier prefix.